**I'm new to this and mostly want to work on individual images and videos. Which tools in the Cloudinary connector for Claude deal with the assets themselves, like adding, renaming or removing one?**

Six of the tools on the Cloudinary connector's Claude marketplace listing fit that job. For adding media there is `upload-asset`. For changes there are `asset-public_id-rename` and `asset-update`, and for looking up an asset there is `get-asset-details`. Deletion has two separate tools, `delete-asset` and `delete-derived-assets`. Note the spelling of `asset-public_id-rename`, which mixes hyphens with an underscore in `public_id`. These six are part of the 22 tools that the listing names.